Claude Haiku 5.5 is rated fastest in comparative latency, and it has the lowest price beside three other models in the lineup, starting from $0.10 input and $0.50 output per million tokens. Claude Sonnet 5.6 is rated fast at $2 / $10, Claude Opus 5.6 moderate at $4 / $20, and Claude Fable 5.2 moderate at $8 / $40. The ratings are relative; actual latency depends on prompt length, output length, and thinking effort.